While testing a checker for a meal planning app, a developer notices that the proof for one Anthropic access event arrived with a signed summary unlike the one validated earlier in the run. The code was about to use it directly.

This can happen in the Access Transparency transparency log (beta, read through the Compliance API). An inclusion proof response, which shows an event is in the log, can carry a different checkpoint from the one held. A checkpoint is the signed statement committing to all entries, and this one starts untrusted.

Before verifying anything against it, the checker compares its first line byte for byte with the derived origin, `axt.anthropic.com/<your organization UUID>`. It then verifies the signatures from the required keys and links the checkpoint into its history with a consistency proof. Only afterward does it walk the event's audit path to that root hash.